**If Bash is in `allowed_tools`, a hook can't stop it, can it?**

*I've pre-approved Bash in the Claude Agent SDK for Python, so I figure every command goes through. I still want one script blocked.*

A `PreToolUse` hook can block that script even with Bash allowlisted. Suppose `check_bash_command` is a hook function that returns a `"deny"` permission decision for any command containing `foo.sh` and `{}` otherwise:

```python
options = ClaudeAgentOptions(
    allowed_tools=["Bash"],
    hooks={
        "PreToolUse": [
            HookMatcher(matcher="Bash", hooks=[check_bash_command]),
        ],
    }
)
```

Using these options with `ClaudeSDKClient`, a request to run `./foo.sh --help` is blocked despite `allowed_tools=["Bash"]`. A safe command such as `echo 'Hello from hooks example!'` runs as usual.